Claude Tag is one of the tools that, according to Anthropic's article "Building effective human-agent teams," let humans and AI agents work together in the same workspace, collaborating on goals shared by a team. Anthropic compares the result to a multiplayer game. In that comparison, teams of humans set the strategy and Claude executes the work.